**Setting how proactive Claude Tag is**

Claude Tag leaves the level of proactivity in a channel to its users. Proactivity here means Claude replying to messages without being @-mentioned. There are two ways to set it. One is to give Claude a job in the channel that says which messages to pick up. The other is simply to tell Claude to chime in whenever it has something useful.